A regional newspaper keeps a spreadsheet of past certificate fingerprints for the link between Claude and its archive server. During an audit, the engineer wonders when an older row belongs on the list of what is expected.

In a Claude Enterprise MCP tunnel check, an old certificate authority (CA) fingerprint is added from your records in either of two cases:

1. A CA replacement failed or isn't finished, or a CA was lost, and a proxy might still serve the old server certificate. Proxies on added hosts count.
2. An install (a deployment of the tunnel stack) that has ever connected to this tunnel prints nothing, or prints a fingerprint that an Owner doesn't find under **Certificates** on the tunnel's page.

The reason is that a proxy can use an old CA that the fingerprint command doesn't print. The Owner helps with this step.